A developer at a property management company, Omar, wants tenants to upload photos of leaks and broken fixtures so that Claude can describe the damage. His prototype pastes the file name into the prompt text, and the uploads arrive in a mix of formats, including TIFF scans from the office copier.

The Claude API accepts images in an image content block, which is an item of type `image` inside the message content. According to the Claude documentation used in the July 2, 2024 Claude Cookbook guide on retrieval augmented generation, the image was sent base64-encoded, and the supported formats were JPEG, PNG, GIF and WebP. Omar should base64-encode each photo and include it as an image content block in the message. TIFF was not among those four formats, so his upload step should convert the scans to a supported format such as PNG first.